Priority Tier, one of three Claude API service tiers along with Standard and Batch, has an uptime target of 99.5 percent and uses prioritized computational resources. The API handles its requests ahead of all others, which helps minimize "server overloaded" errors even during peak times. The 99.5 percent figure is stated as a target. Service tiers are legacy, and Priority Tier is open only to organizations with an existing capacity commitment, which they can use through the contract end date. New commitments are no longer available for purchase.